**Q: SlickTrip plugin for Claude: account needed? Cost?**

An account is needed, and it is free. When you connect SlickTrip, the flight, hotel and seat price tracker listed in the Claude marketplace, it asks for a free SlickTrip account. There are three ways to sign in: Google, Apple or email. Once the connection is made, search, alerts and saved lists all work right inside Claude. SlickTrip itself takes no payment for travel either. It does not sell tickets, and purchases happen at the airline's or seller's own checkout.